**Q: How do I get one identical system prompt for every user with the Agent SDK preset?**

Turn on the option that excludes dynamic sections, inside the `claude_code` preset object. In the Claude Agent SDK it is `excludeDynamicSections: true` for TypeScript (v0.2.98 or later) and `"exclude_dynamic_sections": True` for Python (v0.1.58 or later):

```python
system_prompt={
    "type": "preset",
    "preset": "claude_code",
    "exclude_dynamic_sections": True,
}
```

The per-user context then moves into the first user message. Only the static preset and your `append` text, if any, remain in the system prompt, so identical configurations share a prompt cache entry across users and machines. The cost is that instructions in a user message carry marginally less weight, so auto memory guidance may be followed less consistently.